An agent continuing an earlier session already has that session's files loaded, so it may overlook a file added since, such as `app/retry.py`. The Claude Cookbook's scheduled repository reviewer, a Python recipe on the Claude Agent SDK, guards against this by opening its follow-up instructions with "List the repository's files again, then read the source files as they stand now." That second run answers in the follow-up schema, and it continues the earlier conversation because run 1's `session_id` is handed to the `resume` option of `ClaudeAgentOptions`.

```python
resume=resume_session_id,  # first.session_id on the follow-up run
```